On trivia night, a pub-quiz app generates bonus rounds for hundreds of venues at once. Most of its accelerated requests to Claude Opus 5.5 succeed, but in the first minutes some fail outright, and the developer had expected them merely to slow down.

This is how fast mode behaves on the Claude API. A request with `speed: "fast"` to a supported model that runs at fast speed returns normally, with `usage.speed` set to `"fast"`. A request that exceeds fast mode's rate limits, ramp limits, or capacity comes back as a `429` or `529` error.

Fast mode's rate limit is separate from standard rate limits. Its ramp limits can produce a `429` after a sharp increase in fast mode usage, even while the organization is under its fast mode rate limit. The quiz app's error handling has to cover both status codes.